# Troubleshooting PowerShell command errors in Claude Code on Windows

Claude Code sometimes stops a PowerShell command or flags a problem with it. In most of these cases you fix it by asking Claude to write the command differently. The entries below are keyed by the text you see.

**`it is too long to hand to PowerShell on Windows`** or **`on Windows, one this long runs only if it can be checked whole`**

The command's length is the obstacle. Ask Claude to put the long text in a file and then run a short command.

**`Windows PowerShell 5.1 ignores -Include and -Exclude in Get-ChildItem -LiteralPath`**

In Windows PowerShell 5.1, the `-Include` and `-Exclude` options are ignored when `Get-ChildItem` is called with `-LiteralPath`. Ask Claude to filter the results with `Where-Object` instead.

**`read-only in PowerShell in any letter case`**

The command uses a variable name that PowerShell treats as read-only. Switching between capital and lowercase letters doesn't help, because the restriction holds in any letter case. Ask Claude to rename the variable.

**`Claude Code did not run this command`**

This opening phrase is general, and the useful part comes after the colon. Read the reason given there, and if it names a fix, follow it.

A single request can cover the first three problems when they appear in the same task:

```text
Put the long text in a file and run a short command.
Filter the listing with Where-Object instead of -Include.
Rename the variable that PowerShell reported as read-only.
```